In a spreadsheet add-on for lab technicians, Claude's explanation of an analysis fills a sidebar as it is generated. The add-on decides a request went fine once the first words appear. A technician reports a sidebar that froze mid-sentence and still looked like a real answer.

Early text doesn't prove success. A streamed Claude API response can end in a refusal after text is already on screen. A refusal occurs when a safety classifier, a check on requests and responses, declines the request, which can happen before any output or partway through. The HTTP status stays 200, so error handling doesn't fire.

Streaming apps therefore need to handle streaming refusals too. The add-on should treat displayed text as provisional until it knows `stop_reason`. If the value is `refusal`, it discards the partial output, shows the explanation or its own message, and can retry on another model.